# Choosing between Claude in Chrome and the built-in browser in Claude Desktop on 3P

Claude Desktop on third-party (3P) gives Claude two routes to the web during tasks and Code sessions: Claude in Chrome and the built-in browser. Three questions settle which one fits.

**How is the app managed?** Only organizations managed from the Enterprise Admin Console can use Claude in Chrome on 3P. The extension depends on the work-account sign-in to Claude Desktop, and no other organizations use that sign-in. If your configuration arrives through MDM, a local file or a bootstrap server, the built-in browser is your option.

**Where are the pages that Claude needs?** Claude in Chrome is Anthropic's browser extension. It works inside the user's own Google Chrome or Microsoft Edge, with the tabs and sign-ins already present there, so it fits work on sites where the user is signed in. Model requests continue to go to your inference provider. The built-in browser adds a **Browser** pane to tasks and Code sessions, where the user can open any site and sign in to it.

**Where does the session run?** In the **Browser** pane, Claude can open and read pages, click, type, fill in forms, take screenshots and run JavaScript on a page. It can't use the pane in an SSH remote session or in a Code session in Windows Subsystem for Linux (WSL).

An organization that can use both doesn't maintain two site lists. On the **Claude in Chrome** page in **Organization settings** on claude.ai, an admin picks either every site except blocked ones or only allowed sites, and enters sites with **Add websites**. The built-in browser applies those same site permissions for the organization.